**New to leading PD here. When I run the AI fluency session, is there something I can give the teachers who attend, or is everything aimed at the presenter?**

Participants get something too. The AI Fluency for pK-12 Train the Trainer kit on Claude Academy includes a learner workbook, which you, as facilitator, hand to the teachers attending your session. It comes with the pieces that you use to lead: a ready-to-run workshop deck and a facilitator guide with slide-by-slide talking points and timing, built into the deck as speaker notes. The course's lesson titled Train the trainer kit lays out everything included and how to use it.